"Cannot read property of null" during initialization of the Zoom Meeting SDK Web Component View means the container element is not ready. A typical trigger is setting `zoomAppRoot` from `document.getElementById('meeting')`, which might return null. For React, the troubleshooting guide in the partner-built Zoom plugin (anthropics/knowledge-work-plugins) attaches a `useRef` to the container div and calls `client.init()` inside `useEffect` once the ref is set.

```javascript
const containerRef = useRef<HTMLDivElement>(null);

useEffect(() => {
  if (containerRef.current) {
    client.init({ zoomAppRoot: containerRef.current });
  }
}, []);

return <div ref={containerRef} />;
```